**Q: I saw Basic Docs on the Claude marketplace and assumed it only handles government forms like the W-9. Is that all it does?**

A: No, it covers more than form filling. Government forms such as the W-9, the I-9 and the U.S. passport application (DS-11) lead the Basic Docs listing, but the same description names other uses. You can ask Claude what a visa asks for. You can also have it make an invoice or a résumé. The listing's caveats are worth keeping in mind for visa questions as well as forms: Basic Docs is not legal advice, and it hands nothing in.